When sessions in Claude Desktop on 3P skip the proxy that the app is using, the goal is to get a proxy to the agent (the Claude Code engine behind each session). An administrator has two routes. One is editing the PAC script, the proxy auto-configuration file, so that its rule for the inference host is corrected. The alternative is setting a fixed proxy through managed configuration, and the key that does this is `egressProxyUrl`.